To send a key and additional fixed headers to a remote MCP server from a Claude custom connector, one form of the **Add custom connector** dialog uses two places. The key is entered after picking **API key**, with **Send as** setting which header carries it. Remaining headers are created with **Add extra header** under **Other options**. You can recognize this form because it asks how people sign in through a **Sign-in method** menu.